**I break out of my Java stream loop as soon as the Managed Agents session goes idle, since idle means done. Yet some tasks end half finished. Why?**

Idle does not always mean done. A Claude Managed Agents idle event carries a stop reason, and `requires_action` says the session is waiting on your client. Keep streaming in that case. With the Anthropic Java SDK, leave the loop only for other stop reasons:

```java
if (event.isSessionStatusIdle()) {
    if (!event.asSessionStatusIdle().stopReason().isRequiresAction()) break;
}
```

This check sits in the loop over `client.beta().sessions().events().streamStreaming(session.id())`. Staying connected is half of the fix: a tool call paused for your decision still needs its answer, which you send as a `BetaManagedAgentsUserToolConfirmationEventParams` event when handling that call's own tool-use event.